**How to rate and report a contact route with the lead-finder skill**

The lead-finder skill in Anthropic's Small Business plugin gives 20% of each lead's score to reachability, meaning how directly the business owner can get in front of the decision-maker. Its scoring guide sets out the following work for Claude.

1. **Look for a warm path.** A warm path is a route through someone who would make an introduction. Cross-check each target company against the owner's existing customer list, shared associations and overlapping geography. According to the guide, a referral route converts several times better than anything cold, and owners consistently underestimate how many such routes they already have.

2. **Rate the route on the reachability scale.**

| Route | Score |
|---|---|
| Shared customer or mutual connection who would introduce | 10 |
| Named decision-maker with a verified direct contact | 8 |
| Named decision-maker, contact inferred but unverified | 6 |
| Named person, but not the decision-maker | 4 |
| General company contact only | 3 |
| No contact route found | 1 |

Verification is worth two points on this scale: the same decision-maker rates 8 with a verified direct contact and 6 when the contact is only inferred.

3. **Write the lead up as a rank and a reason.** The owner sees where the company placed and why, and the arithmetic stays out of view. The guide holds that owners do not want a weighted formula; they want to know why a company is number three. Its illustrative good entry gives the rank, the company's size and distance, a dated trigger and the current vendor's poor reviews, and then ends on the contact route: "Contact: Dana Whitfield, Facilities Director, direct line verified."